**The secret that signs Video SDK tokens**

Signing tokens for a Unity app built on the Zoom Video SDK takes a secret, and the Zoom Plugin's Unity reference says that this secret is required and is for the server only. It is listed under App Credentials for the Video SDK app in Zoom Marketplace. In the partner-built Zoom Plugin for Claude, found in the GitHub repository anthropics/knowledge-work-plugins, the environment variable that carries it is `ZOOM_VIDEO_SDK_SECRET`.